**Host allowlist counts on the `network` update entry**

Four optional, nullable numbers on the `network` entry of the Claude Compliance API's `environment_updated` activity describe the environment's host allowlist:

- `previous_num_allowed_hosts`: hosts before the change; unset when the previous networking mode carried no allowlist.
- `current_num_allowed_hosts`: hosts after the change; unset when the new mode carries no allowlist.
- `num_added_hosts`: hosts added; unset when either side carried no allowlist.
- `num_removed_hosts`: hosts removed; unset under the same either-side condition.